**Porting reference: authentication option names in each SDK language**

Teams that call Claude Models on Google Cloud (Anthropic managed) from several languages meet the same three constructor options under different names. A *token provider* is a function or token source that returns an access token. A *credentials object* is a Google credentials object. *Skip auth* tells the client to send no `Authorization` header, for setups where a proxy attaches the token.

| SDK | Token provider | Credentials object | Skip auth |
| --- | --- | --- | --- |
| Python | `token_provider` | `credentials` | `skip_auth` |
| TypeScript | `bearerTokenProvider` | `googleAuth` | `skipAuth` |
| C# | `GoogleCloudClientOptions.TokenProvider` | `GoogleCloudClientOptions.GoogleCredential` | `GoogleCloudClientOptions.SkipAuth` |
| Go | `TokenSource` | not available | `SkipAuth` |
| Java | `.bearerTokenSupplier()` | `.googleCredentials()` | `.skipAuth()` |
| PHP | `tokenProvider` | `googleCredentials` | `skipAuth` |
| Rust | `Auth::token_provider()` | `.auth(credentials)` | `.auth(Auth::None)` |

In Ruby, the credentials object is passed as `google_credentials`.

Four points matter when moving code from one row to another:

* **Token lifetime.** The client calls your token provider on every request, so your code owns caching and refreshing. Go is the exception: its client takes an `oauth2.TokenSource` and keeps the token until it expires.
* **Go's missing option.** The Go SDK has no credentials object option. Code ported to Go uses `TokenSource` or relies on Application Default Credentials (ADC).
* **Java's entry point.** `GoogleCloudBackend.fromEnv()` is the call that reads ADC along with the environment variables for project, location, workspace ID and base URL.
* **Skip auth stands alone.** It can't be set together with the credential options, so remove any token provider or credentials object when a proxy takes over the token.